A surface, in Agent Skills terms, is a place where a custom Skill is uploaded and used, such as the Claude API, claude.ai or Claude Code. A custom Skill exists only on the surface that received it. One uploaded to the API is unavailable on claude.ai and in Claude Code, and the reverse is also true. Each surface needs separate uploads and separate management. An organization that uses several of them has to implement its own synchronization process to keep the copies consistent.